A 400 error from the Claude API on a request that is marked for the customer to pay and that uses billable code execution has a known cause: the two can't be combined. The fix is to change the payer for that request, sending it as platform-paid so that the platform covers it. This limit is part of linked billing, the beta feature in which customers link their Claude Console organization to a platform's app and Anthropic bills them directly.